**Q: With coding agents I've always fed the work in small pieces, because otherwise I get half-written functions and placeholders. Should I keep doing that with Claude Opus 5?**

You'll get better results the other way around. Claude Opus 5 performs best on coding when it receives the complete task specification up front and is then left to run. Put everything the task requires in the first prompt instead of releasing it step by step.

The problem that motivated your habit is also one of the areas that improved compared with Claude Opus 4.8. Claude Opus 5 completes full tasks rather than leaving stubs or placeholders where working code should be.